**Identifying an exception from how the run behaved**

You can often work out which exception fired by looking at the outcome. This applies to errors from the SDK or from a driver's browser actions in the beta browser toolset (Python and TypeScript SDKs). If the run halted and Claude was told nothing, it was `ToolsetUsageError`. If the run went on and the error result held just the exception's message, it was `ToolError`. An error result shaped like `ClassName: message` in Python, or `Error: message` in TypeScript, points to any other exception, which also leaves the run going.